**Reading from and writing to a Managed Agents session with one Rust object**

Listening to an agent and replying to it need no separate clients. In the Rust SDK, a program working with Claude Managed Agents (beta) keeps one handle and uses it for both jobs: opening the stream with `.stream(&session.id)` and posting with `.send(...)`. The builder's `.events(...)` step expects a list, hence the brackets below. That handle comes from `client.beta().sessions().events()`.

```rust
use anthropic::types::beta::sessions::events::{
    BetaManagedAgentsEventParams as UserEvent, EventSendParams,
};

let events = client.beta().sessions().events();
let send = |event: UserEvent| {
    events.send(EventSendParams::builder().session_id(&session.id).events([event]).build())
};
let mut stream = events.stream(&session.id).await?;
send(UserEvent::user_message("Summarize the README")).await?;
```